Crash reports from a wedding-planning app show a `KeyError` on `code` in the Python handler that runs when a venue returns from the Claude approval page. The developer wonders whether these venues are half-linked and need cleaning up.

They aren't linked at all. In the Linked billing flow on Claude Platform (beta), a customer approves an OAuth app to create a connection between their Claude organization and one of the app's user profiles. When the callback to the redirect URI carries an `error` parameter instead of a code, no connection was made, and there is nothing to exchange.

The handler should look for `error` after it has verified `state` and `iss`, and before it reads the code:

```python
if "error" in params:
    raise PermissionError(params["error"])
```

Here `params` holds the callback's query parameters. The app keeps showing that venue as unlinked.